The confidence guard is the third decision rule in the reorder-policy skill of StockPilot, Anthropic's example inventory agent from Code with Claude 2026 Workshop W5. It applies when a forecast was obtained and `confidence < 0.6`. In that case Claude is told not to place a purchase order automatically. It should write an escalation to `/mnt/user/sinks/outbox.jsonl` with the notify-templates skill's escalation template, including the forecast's `flags`. The final answer must give the recommended quantity, say that human review is required, and explain why.